One eval case flipping from pass to fail after a Claude API cost change could be noise, so it justifies neither keeping nor reverting that change. The remedy is repetition: run more trials until the difference stands clear of run-to-run variation. A modest eval with repeated trials is enough for these per-lever calls. Moving production traffic to the winning configuration demands more, namely about fifty cases and no fewer than five trials for each configuration, which is the published bar for production cutover.